An engineer at a game studio has connected the studio's build-status MCP server to Claude Platform through a tunnel installed with the Anthropic Helm chart. Before handing it to the operations team, she wants answers to three questions: how to lock it down, how to swap its secrets, and what to do if one leaks.

Anthropic's Security guidance for MCP tunnels, a research preview feature on Claude Platform, addresses those three topics: hardening, credential rotation and breach response. The Helm chart supplies related controls. Ingress to the proxy pod is denied by default, and `networkPolicy.egress.enabled: true` restricts egress once `networkPolicy.egress.mcpServers` covers the upstream servers.

For the tunnel token, a programmatic-access install (one where the chart's setup component authenticates through Workload Identity Federation) rotates it when she increments `tunnel.tokenVersion` in `values.yaml` and runs `helm upgrade` with `--set setup.force=true`.